Looking up or removing a particular target of a Claude Tag bundle goes through `/v1/organizations/claude_tag/bundles/{bundle_id}/targets/{target_id}`. A GET there produces the union `*anthropic.BetaClaudeTagBundleTargetUnion`, and a DELETE produces `*anthropic.BetaClaudeTagDeletedBundleTarget`. The string argument in Go is the target's ID, `targetID`, followed by a params struct. The Anthropic Go SDK names these beta operations `Targets.Get` and `Targets.Delete`.

```go
target, err := client.Beta.Organization.ClaudeTag.Bundles.Targets.Get(ctx, targetID, getParams)
gone, err := client.Beta.Organization.ClaudeTag.Bundles.Targets.Delete(ctx, targetID, deleteParams)
```